**Code review: Claude Haiku 5.5 settings for a bulk extraction job**

A developer submitted a settings list for a job that sends extraction requests to Claude Haiku 5.5 through the Message Batches API. The list belongs to the application and is not an API request body:

```text
model:        claude-haiku-5-5
API:          Message Batches API
output goal:  up to 250k tokens per request
beta headers: none
set by app:   temperature, top_p, top_k
cached text:  a 300-token prompt
```

**Output goal and beta headers.** The plan wants up to 250k output tokens per request and sends no beta header. On the Message Batches API, Claude Haiku 5.5 can produce up to 300k output tokens, but only when the request includes the `output-300k-2026-03-24` beta header. Please add it. For comparison, the synchronous Messages API limit for this model is 128K tokens.

**Sampling parameters.** Drop `temperature`, `top_p`, and `top_k`. Requests to Claude Haiku 5.5 should omit all three.

**Cached text.** Prompt caching has a minimum cacheable prompt length, which is 512 tokens on Claude Haiku 5.5. A 300-token prompt falls 212 tokens short, so the cost estimate should not assume that it gets cached.

**Missing setting.** Nothing in the list mentions thinking depth. The control for it on Claude Haiku 5.5 is the `effort` parameter, which defaults to `medium` on the Claude API. Record whether the job keeps that default or picks a different level.

The revised lines:

```text
beta headers: output-300k-2026-03-24
set by app:   effort (if not the default, medium)
```